**Q: I assumed Claude's Blackbaud connector works from an exported snapshot of our donor database, so the numbers could be stale. Is that right?**

No, that isn't how it works. The Blackbaud connector fetches real-time data, pulling current information straight from Raiser's Edge NXT. If you ask Claude about a donor's gifts or an event's details, the answer draws on what Raiser's Edge NXT currently holds rather than on a saved export.

The integration is built on Claude's ability to use remote connectors, and that capability is what it relies on to reach Blackbaud. Access stays limited to the data that your Blackbaud account authorizes.